The Anthropic Education Reports form one part of Claude Academy's "Collaborating with AI" collection, which includes four of them. They are "The AI Fluency Index", "How people check Claude's work", "How university students use Claude", and "How educators use Claude". Each full title begins with the prefix "Anthropic Education Report:".